In Claude Code, the longest timeout the model can choose for a foreground Bash or PowerShell command is 10 minutes (600000 milliseconds) by default. That figure comes from `BASH_MAX_TIMEOUT_MS`, although a bigger `BASH_DEFAULT_TIMEOUT_MS` wins, since the larger of the two is the real ceiling. Pushing the ceiling beyond 2 hours affects unattended sessions too: background commands there take it as their maximum time limit, a limit available from v2.1.285 onward.